After June 8, 2026, AI support is the only option for Claude Enterprise users whose organization hasn't designated them to reach Anthropic's human support team. June 8 was the date set for every Enterprise plan organization to come under the Support contacts setting, which reserves human support for designated members.